**Scoring an attempt in the latency cookbook's eval**

An attempt in the Claude Cookbooks latency eval is judged on its first call to a recorder, the tool that finishes a task. Calling no recorder or the wrong one makes the task wrong. Otherwise the call is compared with the task's answer key, with harmless differences of form stripped out first. The outcome includes `correct` and diagnostics, `ids_missed` and `amount_ok` among them. The recorded call is passed in one of two shapes:

```python
{"name": ..., "args": ...}   # or None
```

The `desk_agent` function that does this is `grade(item, recorded)`.